**Tool loop returns 400 on the second request to Claude Opus 5.6**

*The first call works and Claude asks for a tool. My framework then rebuilds the assistant turn: it sorts the blocks and filters out anything blank. I add the tool result, send it, and get a 400. What's the cause?*

The rebuild step is the problem. A Claude Opus 5.6 response can contain `thinking` blocks, which are empty by default, so a filter for blank content removes them. The API answers with a 400 error when thinking blocks have been edited, put in a different order, or partly dropped. Both your sorting and your filtering can trigger it.

When you return tool results, send the assistant message back exactly as it arrived, with its empty `thinking` blocks included and every block in its original position.